**Q: As I understand it, whether copyleft applies depends on how our code is connected to the library, not merely on having it around. Is that how the claude-for-legal `oss-review` skill treats it?**

That matches. The ip-legal skill says the linking relationship determines whether copyleft actually triggers. Static linking, or compiling the works together into one binary, is a strong signal that it does. Dynamic linking leaves the works separable at runtime, and LGPL explicitly permits it ("work that uses the Library"). GPL's position on dynamic linking is contested: the FSF says the result is derivative, while others disagree. Header inclusion or inline functions can create a derivative work depending on how much is included. Separate processes communicating by subprocess or IPC over well-defined interfaces are generally not derivative.